The Fastmail MCP server, available through the Claude marketplace, offers four contact tools:

```
search_contacts
search_org_contacts
create_contact
delete_contact
```

These sit among the 24 tools that the server provides for Fastmail customers and accounts. MCP is an open standard for how AI clients such as Claude talk to external data and tools.